**One first run that does three jobs**

A team migrating a Claude app to cut costs wants its first paid eval run to be affordable, to leave no doubt about the next step, and to begin revealing whether the eval is even within the new models' reach. Low effort on the most capable new-generation tier that could plausibly win on cost meets all three needs. That cell sits in the top-left corner of the model tier × effort grid, and it is where the search procedure called the staircase walk enters.